After a two-week holiday, a game developer named Tunde runs `claude --continue` to return to a long conversation about pathfinding code. Claude Code stops to ask whether he wants to resume, which he hasn't seen before, and he wonders whether merely opening the conversation costs him anything.

He is looking at the "Resume this conversation?" dialog. On Pro, Max, and Ultra plans, it can appear when someone resumes a long conversation after a long break or on a different model. Tunde's holiday is the first kind of trigger. The dialog estimates the share of the 5-hour usage limit that the saved conversation alone would use. That share is used when he types or sends his first message after selecting **Resume**. Typing counts as well as sending, so the time to decide is before he starts writing that first message.